A sales director has a board meeting coming and several open questions. How much did the company sell in total? How did this quarter differ from the last? How far is each region from its target? His company's analysis is done in Alteryx, and he wants answers from the data.

The Alteryx plugin for Claude includes a skill named `alteryx-insights` for such questions. It answers business data questions using the Alteryx One Insights toolset, which is powered by Alteryx Auto Insights. The listing names the analyses it is meant for, among them totals, trends, changes between periods, goal variance and correlations. His sales figure is a total, the quarter-to-quarter comparison is a change between periods, and each region's distance from target is goal variance. He can put all three questions to Claude with the Alteryx plugin added.